**Q: I'm new to building apps that run inside Zoom. What are the different ways my app can get at data?**

There are three, according to the Zoom Apps architecture guide in the zoom-apps-sdk skill of the Zoom plugin for Claude (anthropics/knowledge-work-plugins repository). A Zoom App is a web app that runs in the Zoom client's embedded browser, and it can access data through these layers:

- **Contextual**: SDK APIs such as `getMeetingContext` return meeting, user and participant info, and they need only `config()`.
- **Server-side**: the app's backend calls the REST API with OAuth tokens and reaches the full Zoom API (users, meetings, recordings).
- **Header**: the `X-Zoom-App-Context` header carries user identity and meeting context, and reading it requires the client secret.